Did the Claude API send back an error, or did the request fail to get through? The class of the exception raised by the Anthropic Python SDK tells the two cases apart. An error response from the API, with a 4xx or 5xx status, arrives as `APIStatusError`. An API that can't be reached, or a request that times out, arrives as `APIConnectionError`. Both descend from `anthropic.APIError`.